Only the alerting half of Mireille's aquarium-monitoring product is ready for a newer Claude model. The reporting half has a customer demo next week and must stay untouched.

In Claude Code, the bundled `claude-api` skill has a `migrate` subcommand that accepts a scope written into the prompt. A directory works:

```text
/claude-api migrate everything under src/ to the latest Claude Opus model
```

Individual files work too:

```text
/claude-api migrate apps/api.py and apps/worker.py to the latest Claude Opus model
```

Mireille substitutes her own paths for these. If she gives only the target model, the scope is unclear, so the skill edits nothing yet. It asks her to choose among the entire working directory, a subdirectory, or a list of files. That question is identical whether the code uses the Messages API or Claude Managed Agents (beta).